`web_fetch.url_sources.client_tool_results.except.tools` is a list in `anthropic_beta_agent`, the Anthropic Terraform provider's resource for a Claude Managed Agents agent. It names the custom tools whose results do not contribute URLs that the web_fetch tool may fetch. The list holds between 1 and 128 entries, each with a different name. An empty list is rejected, so "all" is the setting to use when no tool's results should be left out. In this example, `tool_a` and `tool_b` stand for custom tools in the same `tools` array:

```terraform
client_tool_results = {
  except = { tools = [{ name = "tool_a" }, { name = "tool_b" }] }
}
```